A tool execution error on the Claude API is an error thrown by a client tool, one your code runs, while it is working. Report it in a `tool_result` block: the message goes in `content`, and `"is_error": true` flags it as a failure.

```json
{
  "type": "tool_result",
  "tool_use_id": "toolu_01A09q90qw90lq917835lq9",
  "content": "ConnectionError: the weather service API is not available (HTTP 500)",
  "is_error": true
}
```

Given this block in a `user` message, Claude can call the tool again or tell the user what happened, for instance that the weather service is unavailable and that they should try later.